When a file has been deleted, or is not in any organization that the key can read, Anthropic's Compliance API returns a 404 worded according to the requested ID. A message of `No file is found with the provided id.` corresponds to a `claude_proj_file_...` ID. A message of `File not found: ` plus a UUID comes from file and generated-file endpoints alike; that UUID is the file's underlying one, not the value from the request, and the ID behind this wording is a `claude_file_...` ID.